Reviewing approaches to organizing Model Context Protocol primitives, and finding the requirements they share and the gaps they leave, is work already under way in the Progressive Disclosure Working Group. Every facilitator of the group champions it jointly, under the agenda name "Requirements alignment". It is one entry in a list that does not cover everything and is expected to evolve.